A junior analyst at a logistics company has Node.js 20 installed and an API key ready, but he has never pulled a sample project onto his laptop and is unsure which commands to type first. He wants the Claude Financial Data Analyst, Anthropic's Next.js quickstart for analyzing financial data via chat.

The project's README opens its installation with cloning the repository and moving into the app's folder:

```bash
git clone https://github.com/anthropics/anthropic-quickstarts.git
cd anthropic-quickstarts/financial-data-analyst
```

The `cd` step matters because the repository holds several quickstarts, and this one lives in `financial-data-analyst`. The clone address in these instructions uses the name `anthropic-quickstarts`, and so does the path he changes into. From inside that folder he installs the dependencies:

```bash
npm install
```

Setting the API key and starting the development server are the steps that follow.